A support engineer triaging reports for anthropic-sdk-python has three on her desk: retries misbehave, a real API response can't be parsed, and someone wants to know where a test's model name comes from. Patching the files directly is tempting.

The repository's CLAUDE.md says that generator-owned behaviour is fixed upstream. Most of the SDK is generated from the OpenAPI spec, and each of her reports leads back to the generator or the spec:

- Broken generated plumbing (retries, SSE parsing, serialization) is a generator bug.
- A real response that the generated types can't parse is a spec bug.
- The model name in `tests/api_resources/` comes from the spec's `example`.

She treats the retry report as a generator bug and the parsing report as a spec bug, and she answers the third by pointing to the spec's `example`.